**When someone asks a Research Desk analyst for a company's "most recent filing," that just means the latest 10-K, doesn't it?**

Not necessarily. The `edgartools-sec-data` skill, part of the Research Desk workshop in anthropics/cwc-workshops, tells the agent to look at both the latest 10-K and the latest 10-Q and pick whichever of the two is more recent. With the `edgartools` Python package, both come from the same call with a different form:

```python
from edgar import Company

company = Company("NVDA")
latest_10k = company.get_filings(form="10-K").latest()
latest_10q = company.get_filings(form="10-Q").latest()
```

Each result has a `filing_date` attribute. The skill adds one caveat about forms: foreign private issuers file a 20-F instead of a 10-K.